`execute(ctx, name, input)` is the hook method of a driver in the Anthropic TypeScript SDK's beta browser toolset, `browser_toolset_20260801`. Override it and call `super.execute(...)` to run your own code around every call. Override it without calling `super` to forward every call to a remote browser. The method runs after the URL and file policies and after the `confirm` approval callback, which means nothing checks an input that you change there.